**Comments and cycles in Linear, reached through Claude**

To list comments in Linear from Claude, the relevant tool is `list_comments`, and to add one it is `create_comment`. Cycles are covered by a single tool, `list_cycles`. These three names open the list of 22 tools that the Claude marketplace on claude.com shows for the Linear connector, a plugin for managing issues, projects and team workflows in Linear with natural language.